Key revocation under CMEK (customer-managed encryption keys) on Claude Enterprise has a limit related to search. Content that was indexed before your key took effect isn't locked when you revoke the key. That indexed content is encrypted with Anthropic's key rather than yours, and it remains so until it's updated or deleted. A key takes effect up to a day after it's added, which sets the boundary for what counts as indexed earlier.